# Decision Guide: Chat, Cowork or Code in the Claude Desktop App

The Claude desktop app has three modes, each built for a different shape of work.

| Your goal | Mode | What it is for |
|---|---|---|
| Think something through | Chat | Thinking with Claude |
| Hand off a piece of work | Cowork | Delegating to Claude |
| Write and ship software | Code | Building software with Claude |

**Choose Chat when the exchange is bounded.** Chat runs turn by turn and is purpose-built for quick thinking. It can pull from your tools, but you are the one who stitches the steps together.

**Choose Cowork when you can describe an outcome and want it returned complete.** Claude Cowork takes on the context-gathering, analysis, file production and tool use, and it plans, executes and delivers the whole thing. It draws on many tools at once, runs through multi-step plans and returns finished output. Uploading files to Chat does not fully close this gap.

**Choose Code when you are a developer working in a codebase.** Code mode, which is Claude Code, is a full development environment that runs inside your codebase and has terminal and git access.

A useful test between the first two is who connects the steps. If you want to direct each turn yourself, stay in Chat. If you want Claude to carry the work across the steps, use Cowork. Most knowledge workers will spend their time in those two modes and use them for very different things.